**I've set up plenty of integrations before. What Claude capability does the Benevity one depend on?**

The Benevity integration relies on Claude's ability to use remote connectors. Benevity is one such connector, and it gives Claude access to Benevity's database of verified nonprofit organizations. You add it from the connector list in Claude: individual users go to Settings > Connectors and select Browse connectors, while Team and Enterprise organization owners start from Admin settings > Connectors. Unlike integrations that ask you to sign in, this one requires no Benevity account or authentication. It is offered on paid Claude plans, which are Pro, Max, Ultra, Team, and Enterprise.